A principal investigator has five minutes before a department meeting and needs the headline numbers for her planned study: how many participants, and at what power. She does not want to dig through the statistics text.

The closing summary of Step 4 in the clinical-trial-protocol skill (Anthropic's anthropics/life-sciences repository) carries them. This operations and statistics subskill tells Claude to end with a concise summary giving the intervention name, protocol version and date, Step 4 completion status, the sections generated, the operations file with its size, the sample size results, a DRAFT disclaimer and next steps. The skill's example shows the sample size block this way:

```
📊 Sample Size Calculation:
  • Primary Endpoint: [Endpoint name]
  • Sample Size Per Arm: [n_per_arm]
  • Total Enrollment Target: [adjusted_n_total]
  • Power: [power]%, Alpha: [alpha]
```

Those figures remain draft and require biostatistician validation.